Should a download URL contain the session ID or the file ID? For a file that an agent wrote to `/mnt/session/outputs/` in Claude Managed Agents (beta), the answer is the file ID. The session ID is what you use to list a session's files, while fetching the contents of one file means a `GET` to `/v1/files/$FILE_ID/content`. This cURL call carries just the API key and the version header, and `-o` saves the result as `downloaded_file.txt`:

```bash
curl "https://api.anthropic.com/v1/files/$FILE_ID/content" \
  -H "x-api-key: $ANTHROPIC_API_KEY" \
  -H "anthropic-version: 2026-10-21" \
  -o downloaded_file.txt
```